**Deciding whether Claude's request to pause gets an instant reply**

A language school's scheduling bot builds term timetables in the background. Its developer sleeps whenever Claude asks to pause, so simple classroom lookups in the same reply stall, and sometimes the bot sleeps with no job underway.

With async tools on the Claude Messages API (on a model that supports them), that request is a call to the `wait` tool, type `wait_20261101`. Leaving it unanswered for a while is called holding it. A loop holds it only when two things are true: the response calls nothing except `wait`, and a background call is still running.

| Response | Action |
| --- | --- |
| Only `wait`, a call is running | Hold |
| Only `wait`, nothing is running | Answer right away |
| `wait` plus another tool | Answer every call right away |

The last row exists because a hold would delay the other tool's first result.